# Questions about `/usage` in Claude Code: versions, resets and cache counts

**Why did my session cost drop to $0?**
You probably ran `/clear`, which starts a new session and resets the totals in the Session block of `/usage`. Before v2.1.211, the totals survived `/clear` and accumulated over the lifetime of the Claude Code process.

**Why is there no `Prompt cache (main)` line?**
This summary of prompt cache use needs v2.1.251 or later, and it is added only after the main conversation's first API response.

**What counts as a miss?**
A miss is a request that re-processed content already held in the cache. The line gives the time of the most recent miss and the number of tokens those requests wrote back to the cache.

**Will Claude Code tell me what caused it?**
Sometimes. With v2.1.260 or later, the line adds text such as `likely cause: tool definitions changed` when Claude Code can identify a likely cause for the last miss.

**Does compaction raise my miss count?**
No. If Claude Code has just rewritten the conversation itself, through compaction or by clearing old tool results from context, the resulting miss is recorded as an expected rebuild. You see that part of the line only after the first expected rebuild.

**Does the line work through a gateway?**
Yes. Claude Code derives the counts from the cache token fields in API responses, so any provider or gateway is covered.

**Can a script use these numbers?**
Status line scripts get the same values from the `prompt_cache` object.